Chiara, a technical writer who also maintains her team's website code, is writing a Claude Code rule that concerns both the Markdown pages and the stylesheets. One file pattern can't neatly describe both groups, and she would rather not duplicate the rule.

Since Claude Code 2.1.84, the `paths:` frontmatter in rules and skills accepts a YAML list of globs. A glob is a file pattern with wildcards, and frontmatter is the YAML block at the top of the file. Chiara gives each pattern its own list item:

```yaml
paths:
  - "docs/**/*.md"
  - "site/**/*.css"
```

The list form works the same way in a skill's frontmatter as in a rule's, since the 2.1.84 change covers both.